`ant beta:sessions create` starts a session in the self-hosted Docker demo from Anthropic's claude-quickstarts repository. It can be run from any other terminal or machine that has the same `claude-lock.json`. In that lockfile each resource's ID is keyed by the file that declares it, so `jq` extracts the agent and environment IDs first.

```sh
agent=$(jq -r '.resources["./agents/sandbox-demo.md"].id' claude-lock.json)
environment=$(jq -r '.resources["./environments/self-hosted.yaml"].id' claude-lock.json)
ant beta:sessions create --agent "$agent" --environment-id "$environment" \
  --initial-event '{type: user.message, content: [{type: text, text: "Which tools do you have? Try each one."}]}'
```